A rule that nothing gets applied, sent, written or published without a yes still leaves a question open: how far does a given yes reach? The Claude for Manufacturing plugin answers that in one place rather than skill by skill. Its answer is a shared document titled "Approval gates — what a yes covers, and what it does not," which binds each skill with a gate. It sits at `plugins/claude-for-manufacturing/shared/approval-gates.md` in the anthropics/claude-plugins-official repository on GitHub.